**An upgrade that copies tags**

A project upgrade turns up in reports as two IDs: the classic project's `claude_proj_` ID and the upgraded project's `chan_` ID. If the upgrade copied the classic project's tags, a report by project tag from Claude Platform's Usage and Cost Analytics API (beta, header `analytics-usage-cost-2026-08-24`) places both IDs' usage under the same tag value. That lasts until a tag changes on one of the two IDs. Not every upgrade copies tags.